Risks that are controllable and material are the ones Claude is told to concentrate on when assessing risk with Anthropic's Operations plugin. The expected deliverable is a risk register, meaning a documented list of risks, arranged by priority, in which the mitigations are specific and actionable. Both directions come from the plugin's risk-assessment skill, defined in `operations/skills/risk-assessment/SKILL.md` in the anthropics/knowledge-work-plugins repository.